**Looking at a saved event log from one Managed Agents task, I count several `session.status_idle` events before the work was done. Is the API sending duplicates?**

Those are most likely real, short-lived idles. A Claude Managed Agents session can go idle in the middle of its work: between parallel tool executions, while it waits for you to send a `user.tool_confirmation` (your allow or deny decision on a tool call), or while it awaits a `user.custom_tool_result` (the output of a tool your client runs).

Because of that, a client that exits on the first idle event stops too early. Read the event's `stop_reason` instead. Keep consuming when `stop_reason.type` is `requires_action`, and break when it is anything else or when `session.status_terminated` arrives.